**Did a rejected turn cost anything?**

A travel-booking agent keeps its conversation on the server and uploads only new messages each turn. One turn is rejected, and the developer wonders whether tokens were spent or the stored conversation was damaged.

The agent uses message threads, a Messages API beta (`thread` parameter, header `message-threads-2026-08-12`). The coded thread errors are `thread_not_found`, `thread_fingerprint_mismatch`, `thread_already_continued`, `thread_continue_in_flight` and `thread_unsupported_request`. All five come back before the model runs. Such a request consumes no tokens, and both the thread and its expiry time stay as they were.

To branch on the cause, read `error.details.error_code`. The `error.type` field is coarser: it is `not_found_error` for the 404 error (`thread_not_found`) and `invalid_request_error` for the four 400 errors. Four different problems share that second type, so the code is what tells them apart.